Suppose a chat product runs on Claude Haiku 5.5 and wants every refused stream handed to a second model automatically. That coverage is incomplete for this model. A retry performed inside the Claude API, called server-side fallback, is unavailable for Claude Haiku 5.5. A retry performed by the SDK, called client-side fallback, handles some mid-stream refusals and skips others, so the developer has to consult the list for the SDK in use. A refusal here means that a safety classifier stopped the response. When no retry follows, the app replaces the partial text and drops the declined turn from the history.